**Noting a finished co-browsing session on a Zendesk ticket**

To leave a record of a completed Zoom Cobrowse session in Zendesk, a developer can post a comment on the related ticket. The comment reports completion along with two values, the PIN used for the session and how long it lasted, and its `public` option is set to `false`.

```javascript
await zendesk.tickets.addComment(ticketId, {
  body: `Cobrowse session completed. PIN: ${pin}. Duration: ${duration}`,
  public: false
});
```

This Zendesk example appears in the customer support co-browsing guide of the partner-built Zoom plugin for Claude, and the method it relies on is `zendesk.tickets.addComment`.